Marisol runs a small bakery and wants help drafting her weekly supplier emails, so she starts signing up for Claude. Partway through, a screen asks for her phone number, and she wonders whether she has done something wrong.

She hasn't. When a person first creates a Claude account, phone verification is part of the process. Marisol enters a phone number from one of Claude's supported locations, meaning the places where Claude is available, and Claude sends her a verification code by text message. She types that code into the box on the screen and clicks "Verify code." That click finishes both the verification and the creation of her account, and she can then start chatting with Claude about her supplier emails.